`claude-opus-4-5-20251101` and `claude-opus-4-5` both identify Claude Opus 4.5, whose deprecation Anthropic announced on November 23, 2026. The announcement scheduled the model's retirement on the Claude API for January 22, 2027, and recommended migrating to Claude Opus 5.5. That schedule is specific to the Claude API. For the dates that apply on other platforms, consult the Model deprecations page.